**Q: Two things I can't find: how to pick the model for a Claude Code slash command, and how to make a command manual-only.**

Both are frontmatter fields, set in the YAML block between the `---` lines at the top of the command file. The `model` field specifies the model, and the plugin-dev command-development skill gives `sonnet`, `opus` and `haiku` as example values. For a manual-only command, set `disable-model-invocation` to `true`. A header using both fields could look like this:

```markdown
---
description: Review code for issues
model: sonnet
disable-model-invocation: true
---
```